Someone debugging a failed span delivery to an Anthropic OpenTelemetry destination will not find the response body the endpoint returned, any request header's value, a network address or TLS details in the recorded error. The message is a description such as `connection failure` or `redirect (status 301)`. That restriction applies to `last_error`, part of `delivery_health.traces` in the Anthropic Terraform provider's `anthropic_beta_telemetry_destination` data source.